**Why would anyone sign the same Claude Enterprise member out twice? Seems redundant.**

After a lost or stolen device, two situations call for a repeat of `POST /v1/organizations/users/{user_id}/sign_out` (in beta). One is a sign-in that appears in the audit log export or the Activity Feed after your first request. The other is a person who was signing in to an app such as Claude Code at the time. In either case, send the request again after 5 minutes.

If you can't send it, use the **Sign out everywhere** action on the Members page of claude.ai organization settings again. Warn the member before you repeat the sign-out, because it also ends any session they have started since the first one.